After allowing Anthropic's plugin marketplace company-wide, a DevOps engineer named Sam finds it present on new laptops but missing from build servers and from some colleagues' machines.

When the managed allowlist `strictKnownMarketplaces` contains `anthropics/claude-plugins-official`, Claude Code keeps the official marketplace wherever it is already registered. On a fresh machine, it registers the marketplace at the first interactive terminal session. The automatic step most commonly misses these machines:

- Non-interactive environments that run before the machine has had an interactive terminal session, as Sam's build servers do.
- Machines where Claude Code has been used only through the VS Code extension.
- Machines that already ran an interactive terminal session under a policy blocking the marketplace, such as the empty-array lockdown. Claude Code records that blocked attempt and does not retry once the policy changes.

Adding the marketplace to `extraKnownMarketplaces` in the same `managed-settings.json` covers them.